**Decision guide: resolve, ignore, assign or delete a Sentry issue**

The `sentry-api` skill in Anthropic's claude-tag-plugins repository documents these choices for Sentry's REST API. Each single-issue call uses `/api/0/organizations/{org}/issues/{issue_id}/`, where `{org}` is the organization slug and `{issue_id}` is numeric.

**Need context before deciding?** A GET returns the issue with `stats` (24h and 30d series), `firstRelease`, `lastRelease`, `activity` and `userReportCount`.

**Is it fixed?** Send a PUT. `status` accepts `resolved`, `resolvedInNextRelease`, `unresolved` or `ignored`, and `statusDetails` adds specifics. The resolve options are `{"inRelease":"ver"}`, `{"inNextRelease":true}` and an `inCommit` object naming a repository and commit:

```json
{"status":"resolved","statusDetails":{"inCommit":{"repository":"o/r","commit":"sha"}}}
```

**Should it be ignored?** The ignore options for `statusDetails` are `ignoreDuration`, `ignoreWindow` and `ignoreUserWindow`, all in minutes, plus the numbers `ignoreCount` and `ignoreUserCount`.

**Does it need an owner?** Set `assignedTo` to a user email or to `team:<team_id>`, taking the numeric team id from `GET /api/0/organizations/{org}/teams/`. The same body can set the booleans `hasSeen`, `isBookmarked`, `isSubscribed` and `isPublic`.

**Should it be removed?** DELETE on the issue path deletes it, and the deletion is asynchronous.

**Many issues at once?** Use PUT or DELETE on `/api/0/organizations/{org}/issues/`, selecting with `?id=1&id=2` or `?query=is:ignored`. The bulk PUT takes the same body as the single one. Without either selector, the call changes or deletes up to 1,000 unresolved issues, and an empty `query=` matches resolved issues too.